A trainee estimator is listing everything that must be cut on a plate, including six identical holes. He wonders whether to write six lines, and whether he can skip noting where on the print each item came from.

The Features block of the geometry estimate contract, part of the claude-for-manufacturing plugin in anthropics/claude-plugins-official, takes one row per feature or patterned feature set, so the holes can share a row with a `count` of 6. Each row requires `type` (face, pocket, through-bore, hole pattern, fillet, chamfer, slot, thread), `count`, `dimension` (with units, as read), `tolerance_driver` (whether the tolerance decides the process), `reading_basis` (how the value was read) and `source_ref`.

He cannot skip the last one. `source_ref` gives the view and zone, or the note number, and a feature with no `source_ref` is not permitted.